**Briefing for IT admins: memory controls in Claude Desktop on third-party (3P)**

Anthropic's changelog entry of Dec 10, 2026, titled "Memory controls for Claude Desktop on third-party (3P)", introduced an admin control over Claude's memory. The entry is filed under the product Claude, the Desktop surface, and the IT and admins department.

**Who it concerns.** Claude Desktop on third-party (3P) refers to the setup in which an organization sends Claude Desktop's inference through a provider that the organization configures. Admins in organizations that run this setup gained the ability to turn off Claude's memory outside Code.

**How the control is set.** An admin switches the memory off by adding the entry `mcp__memory` to the setting `disabledBuiltinTools`. The scope Anthropic states for this control is Claude's memory outside Code.

**Version requirement.** The `mcp__memory` entry works in version 19.9903.0 and later of Claude Desktop on third-party (3P).

**Side effect on existing configurations.** An admin may already have listed `mcp__memory` in `disabledBuiltinTools` for a different reason, namely to block an MCP server named memory. From version 19.9903.0 of Claude Desktop on third-party (3P) onward, that same entry turns off Claude's memory outside Code too. The admin does not have to add anything for this to happen, because the string that was written to block the server is the string that now controls the memory. An organization whose `disabledBuiltinTools` list predates the Dec 10, 2026 announcement can find out whether it is affected by looking for `mcp__memory` in that list.